# Practice set: errors and beta requests in Rust, with solutions

These exercises use the Claude API Rust SDK, which is in beta. Assume that `client` is an `anthropic::Client`.

**Exercise 1.** A `match` on `client.messages().create(params).await` must print a notice for rate limits only. Write the imports and the arm.

*Solution.* Both names come from the root of the `anthropic` crate, and a guard narrows the API variant:

```rust
use anthropic::{ApiErrorKind, CallError};
```

```rust
Err(CallError::Api(error)) if error.kind() == ApiErrorKind::RateLimit => {
    eprintln!("Rate limited: {error}");
}
```

**Exercise 2.** Does that arm catch a request that timed out? Finish the `match` so that timeouts are logged and remaining errors go to the caller.

*Solution.* It does not, because a timeout arrives as `CallError::Timeout`, outside `CallError::Api`. Two more arms complete the error side:

```rust
Err(CallError::Timeout(error)) => eprintln!("Timed out: {error}"),
Err(error) => return Err(error.into()),
```

**Exercise 3.** Compaction is a beta feature that is set as an edit inside a request's context management configuration. Which setter call enables it, and where do the types come from?

*Solution.*

```rust
.context_management(BetaContextManagementConfig::new().add_edit(BetaCompact20260112Edit::new()))
```

Import `BetaContextManagementConfig`, `BetaCompact20260112Edit`, `BetaMessageParam` and `MessageCreateParams` from `anthropic::types::beta::messages`. The last one belongs on that list despite lacking a `Beta` prefix.

**Exercise 4.** A request for `claude-opus-5-6` includes the setter from Exercise 3 and is sent with `client.beta().messages().create(&params)`. What is still missing?

*Solution.* The beta header is absent. Filling in a beta field leaves the headers unchanged, so the chain also needs `.add_beta("compact-2026-01-12")`.